Before the real help articles are finished, Amara, a contractor building a customer support chatbot, tests her prompt with a two-line placeholder policy. The bot passes easily, which tells her little.

A better stand-in is described in the Claude Cookbook recipe "Generate synthetic test data for your prompt template", a Python notebook that calls `claude-sonnet-5-5` through the Claude API. Its example template has two variables, `DOCUMENTS` and `QUESTION`. The plan that Claude wrote before generating values treats `DOCUMENTS` as content from the company or a developer, probably pulled from a knowledge base, CMS or database and inserted by a retrieval system or a static config.

By that plan, a realistic value runs several hundred words and uses headings or a Q&A format. It has concrete details such as timeframes, fees, conditions and contact info, in a neutral, professional tone. Amara can generate a policy like that with the recipe.